**Follow-up turns after a streamed thinking summary: what do I keep?**

*Q: My assistant streams Claude's thinking summary and answer with the Python SDK. For history I just glue `delta.thinking` and `delta.text` into strings. Good enough for the user's next message?*

Those strings are fine for display, but they leave out the thinking block's signature. The signature is a part of the block that comes last when the block streams, and neither `delta.thinking` nor `delta.text` is where your loop would pick it up.

To continue the conversation, build the final message with the SDK's helper so that the signature is kept, and use that message as the assistant turn. This applies when you stream with `display` set to `"summarized"` in the `thinking` parameter and plan another turn.